**Clearing a setting by deleting its line**

Taking a field out of a resource file can clear it on the Claude API, with one condition: the API must permit clearing that particular field. Where it doesn't, the resource holds on to whatever value it has now. Fields your file has never mentioned are likewise left alone, so silence about a setting is not an instruction to empty it. These are the rules followed when you reapply an edited file with `ant apply`, the `ant` CLI's file-sync command (version 1.30.0 or later).